A board-game publisher's rulebook generator asks Claude to keep going whenever a draft is cut off, but nothing limits how many times it asks. The developer wants a firm ceiling and an early exit.

On the Claude Messages API, `stop_reason` equal to `max_tokens` marks a response that reached its output limit. A bounded Python loop collects each text block and leaves as soon as any other value appears:

```python
def get_complete_response(client, prompt, max_attempts=3):
    messages = [{"role": "user", "content": prompt}]
    full_response = ""
    for _ in range(max_attempts):
        response = client.messages.create(
            model="claude-opus-5-6", messages=messages, max_tokens=4096
        )
        full_response += next(
            (block.text for block in response.content if block.type == "text"), ""
        )
        if response.stop_reason != "max_tokens":
            break
        messages = [
            {"role": "user", "content": prompt},
            {"role": "assistant", "content": full_response},
            {"role": "user", "content": "Please continue from where you left off."},
        ]
    return full_response
```

At most three requests of 4096 tokens each are sent. With Resumable Messages (beta) enabled, this loop can lose text, so resume the turn through that feature instead.